Deploying Claude Desktop on 3P (third-party inference) against Amazon Bedrock in AWS GovCloud (US) involves two region-specific points. For network access, the administrator lets the app through the firewall by allowing the FIPS endpoints. For the model list, an ID beginning with `us.` is the wrong form. In any region whose name matches `us-gov-*`, the inference-profile IDs entered under **Models** have to begin with `us-gov.` instead.